The organization on the Claude API that holds your user profiles is the right one to link an AWS account to when you set up zero data retention (ZDR) for end customers (your company's customers) on Amazon Bedrock. Settle on it before the admin signs in to Anthropic's Verification Portal, because you can't unlink an AWS account yourself afterward. A different path applies when your user profiles are on Claude Platform on AWS: ask your Anthropic account team how to get ZDR.